# How to export your own data from Claude

Individual Claude users on the Free, Pro, Max, and Ultra plans can request a data export, which is a downloadable copy of their user information and chat history. Members of a Team or Enterprise plan follow the same steps, but only after an organization Owner or Primary Owner has turned member exports on.

1. **Open the web app or Claude Desktop.** Claude for iOS and Claude for Android can't run an export.
2. **Go to Settings > Privacy** and click "Export data".
3. **Watch your inbox.** Generating the export may take a little while. When processing finishes, a download link goes to the email address associated with your account.
4. **Sign in before you use the link.** The download works only while you are signed in to your account.
5. **Download the file right away.** The link expires 24 hours after it is created, and it may work only once.
6. **Unzip with care.** The export contains a list of your artifacts, and a large export may split that list across several ZIP files. Give each ZIP file its own folder, because the parts may overwrite each other.

If the link expires before you download the file, go back to Settings > Privacy and repeat the export to get a new link. There is one exception. When the link was emailed to you because your personal account closed, you can't repeat the export.